**The `Workflow` tool in the Claude Agent SDK (Python)**

The `Workflow` tool executes the JavaScript orchestration script that Claude writes for a Claude Code dynamic workflow. To trigger one from the Python Agent SDK, allow the tool in `allowed_tools`, ask for a workflow in the prompt, and stream the run through `query()`. The stream covers the launch, progress events, and completion.

```python
ClaudeAgentOptions(
    allowed_tools=["Read", "Write", "Edit", "Glob", "Grep", "Workflow"],
    permission_mode="acceptEdits",
    max_turns=40,
)
```